**My machine has more than one Claude Platform credential configured. Is it defined anywhere which one wins?**

A precedence order among credentials is defined, and the place to find it is the Workload Identity Federation (WIF) reference for Claude Platform. WIF is one of the platform's three credential options, next to API keys and interactive OAuth login.

The WIF reference specifies three things: the credential precedence order, the schema for the profile configuration file, and the layout of the configuration directory. The first answers your question directly. The other two matter when you write a profile configuration file or need to know how the configuration directory is arranged.